**I thought `ANTHROPIC_API_KEY` was the only thing the Anthropic PHP SDK would read. Are there other options?**

There are two more. When you write `new Client()` with no arguments, the PHP client (`Anthropic\Client`) can resolve credentials from any of three sources:

- the `ANTHROPIC_API_KEY` environment variable
- the `ANTHROPIC_AUTH_TOKEN` environment variable
- a profile created by running `ant auth login` with the Anthropic CLI

So a machine without the API key variable can still authenticate through the token variable or a CLI login profile. The resulting client is the one you use for Claude Managed Agents calls such as `$client->beta->sessions->create`. This argument-free form is preferred for local development.